# Troubleshooting: a tenant usage key gets a 400 error for an excluded organization

**Applies to:** tenant usage keys (beta) in Claude for Government, which read usage and estimated cost across a tenant's organizations through the Analytics API.

**Symptom:** The request returns a 400 error with `organization_excluded` or `all_organizations_excluded`.

**Cause:** The request covers an organization that is excluded from tenant usage keys. Unless the tenant has locked **Tenant usage keys** on, either of these on the organization's own **Config** page excludes it:

* **Tenant usage keys** is saved as off.
* **Analytics API** is saved as off, the tenant hasn't locked **Analytics API** on, and **Tenant usage keys** isn't saved as on.

An **Analytics API** setting that is off only by default, or off from the tenant, is not a cause.

**Fix 1, read the rest:** Add `allow_excluded_organizations=true` to read the other organizations. Alternatively, name the ones you want in `organization_ids[]`. Any organization you don't name, such as one created later, is then left out of the response with no error.

**Fix 2, read everything:** On the tenant Config page, choose **Must use this value** for **Tenant usage keys** and save. This locks the setting on, so every organization is read.

**Finding the responsible setting:** A response's `organizations` list includes excluded organizations. Such an entry has `included` set to `false`, and its `excluded_because` is either `tenant_usage_keys_off` or `analytics_api_off`. The organization's usage is absent from `data`, so don't read its missing row as zero usage.